**Q: Poller returns 401 in the claude-quickstarts self-hosted sandbox demo. What do I check?**

A: Two things can cause it in the anthropics/claude-quickstarts demos, where the poller is the host's `ant beta:worker poll` process authenticating with the environment key.

First, the key may belong to a different environment than the one recorded in `claude-lock.json`, the lockfile where `ant apply` stores resource IDs. Compare the `env_...` ID in that file with the environment you minted the key for.

Second, `ANTHROPIC_BASE_URL` in `.env` may point at a different API host than the one `ant apply` used. The lockfile records that host as `origin.base_url`, so compare it with the value in `.env`.